**Disconnect: the Slack app and the Slack connector**

**Disconnect** appears in two places, because the Claude app in Slack and the Slack connector are disconnected separately.

* On the Claude app's **Home** tab in Slack, it disconnects the Claude account from the app.
* In claude.ai at **Customize > Connectors** (claude.ai/customize/connectors), selecting it for **Slack** disconnects the connector, the Team and Enterprise feature that lets Claude search the workspace.

Disconnecting removes the account connection and deletes past conversations within 30 days.